A form-digitizing service turns scanned paperwork into structured data, and some of its customers send patient records through it. The engineering manager hopes that one Claude organization can carry all traffic under Anthropic's safeguards program.

On Claude Platform, that plan fails in both directions. An organization that processes protected health information (PHI) doesn't get Enterprise Frontier Safeguards (EFS). An organization confirmed in the Verification Portal as not processing PHI loses the option of HIPAA readiness, and that confirmation is among the portal choices that are hard or impossible to reverse.

The manager therefore plans how to split the traffic that includes PHI before accepting the EFS terms. EFS is not a HIPAA-eligible service, and PHI must not be sent to a workspace that uses EFS, including PHI sent on customers' behalf.